The Melio plugin for Claude lets users set up how their vendors receive payments. It also lets them open pending approvals, meaning payments that are waiting for approval, in Melio. The decision on each one is made there: the user approves or declines the payment in Melio. The plugin works by connecting a Melio account to Claude.